Admin API keys are one of two credentials that can read Access Transparency events, which log human access to an organization's data by Anthropic personnel. The other is a Compliance Access Key. Both read from the Compliance API Activity Feed, and the Compliance API has to be on. Admin API keys have a timing condition: a key made before the Compliance API was turned on can't read the feed, so the key must be created afterward.